Consider a coding agent that noted a project's indentation rule in an early session, noted it again a week later, and then recorded a different rule after the team changed its mind. Each write was small and local, so its memory store now holds a repeat and a conflict. Merging the repeat and keeping the most recent rule is the work of a dream, the memory-curation job that Claude Managed Agents offers in research preview on the Claude API.